`redshift-data:` permissions, such as `redshift-data:ExecuteStatement`, `:DescribeStatement` and `:GetStatementResult`, are the IAM action permissions an identity needs on the cluster or workgroup ARN to call the Amazon Redshift Data API. The redshift-api skill in Anthropic's claude-tag-plugins repository adds a credential permission that depends on setup. Serverless needs `redshift-serverless:GetCredentials` on the workgroup ARN. Secrets Manager needs `secretsmanager:GetSecretValue` on the secret ARN. A provisioned cluster with `DbUser` needs `redshift:GetClusterCredentials` (or `GetClusterCredentialsWithIAM`) on these resources:

```
dbuser:<region>:<account>:<cluster>/<dbuser>
dbname:.../<database>
```